For an application that calls Claude through Amazon Bedrock, Vertex AI or Microsoft Foundry, the fallback inputs for a cost profile are the `usage` objects the application has logged and the billing view of that cloud platform. Organization reports replace them only if the traffic does appear in an organization whose reports the developer has a credential to read. Coverage needs checking because none of the three platforms is listed on the page for the Usage and Cost Analytics API.